**Q: Half my tools are web apps that I use in a browser. Can Claude Cowork help with those, or only with files and folders?**

It can help with those through Claude in Chrome. Claude in Chrome extends Claude Cowork to browser-based tools and lets Claude drive web apps. Cowork is Claude working directly with your files, folders, and apps, and Claude in Chrome is the piece to choose when the work lives in the browser. Office documents are handled by a different extension of Cowork, Claude for Microsoft 365. The Claude Academy course "Introduction to Claude Cowork" covers Claude in Chrome in the part titled "Use Claude wherever you work."